A developer at a procurement software company has a pipeline with three Claude calls: one routes a request, one pulls figures out of supplier quotes, and one recommends which supplier to choose. All three currently get the same amount of thinking, though only the last is difficult.

The effort parameter on the Claude Platform controls how much reasoning the model does on a given call. Because it applies per call, each step can be set differently. Anthropic's August 2026 cost guide recommends dialing it down for routing and extraction and turning it up for the final recommendation.

The reason Anthropic gives is that peak rates are then paid only on the calls that need them. In this pipeline, the first two calls would run at lower effort and the third at higher effort.